**`tunnel.connectTokenSecret` and deleting the old Secret**

`tunnel.connectTokenSecret` is the Helm value that names the Kubernetes Secret holding the connect token for a Claude Enterprise MCP tunnel install. When you create the Secret yourself and replace the token, you record the old name from this value before setting the new name. That recorded name identifies what to clean up later. After the Owner revokes the old token, delete the Secret with that name in each cluster that received a new Secret.